Paying $2.50 per million input tokens and $12.50 per million output tokens for Claude Opus 4.7 is the result of a 50% discount on its base prices. The route that gives this discount also offers a beta ceiling of 300K output tokens, well above the synchronous limit of 128K, provided the `output-300k-2026-03-24` beta header is sent. Both advantages belong to the Message Batches API.